A margin of approximately 15% over other models led Vanta to pick a model for compliance remediation. VP of Engineering Iccha Sethi described the result: "We ran eval tests and comparisons of Claude versus other models, and it outperformed them by approximately 15% for the test remediation use case focused on generating Terraform outputs." The number comes from Vanta's own testing, with no model version given, and it is why the company chose Claude.